**Q: I expected the brand-review skill in Anthropic's marketing plugin to give me a before/after rewrite for every issue it finds. It does that, right?**

A: Not for every issue. The brand-review skill, in the marketing plugin of Anthropic's knowledge-work-plugins repository, tells Claude to provide a before/after for the top 3-5 highest-severity issues. Each one shows the original text and a suggested revision, and they appear under the heading Revised Sections. Every issue found still gets a row in the Detailed Findings table, which has a Suggestion column. For a complete rewrite, one of the options Claude offers after the review is to revise the full content with the suggestions applied.